A contractor who set up a city aquarium's feeding-schedule assistant has moved on, and the team wants a new secret for the link between Claude and their server. That secret is the tunnel token of their MCP tunnel (research preview on Claude Platform, deployed with Docker Compose). How they replace it depends on how it was installed.

**Programmatic access (Workload Identity Federation):** increment `--token-version` in the `setup` service in `docker-compose.yaml`, set the federation identifiers, mint a fresh OIDC JWT, run `docker compose run --rm setup`, then `export TUNNEL_TOKEN=$(sudo cat data/tunnel-token)`.

**No programmatic access:** click **Rotate token** on the tunnel detail page in the Claude Console. The current token is invalidated immediately, so update `TUNNEL_TOKEN` on every host promptly.

Both routes finish inside `mcp-tunnel/` by restarting the cloudflared container with the new value:

```bash
docker compose up -d cloudflared
```